An e-learning company on Claude Platform on AWS built a quiz-writing agent months ago. Now the developer wants it to run every Sunday. He learns that it needs an AWS role, searches the Claude Console for a place to add one, and finds nothing.

On Claude Platform on AWS, a scheduled deployment in Claude Managed Agents (beta) creates each run's session as an IAM role, given by the agent's `execution_identity` field. That role can be set only when the agent is created, and it cannot be set in the Claude Console. An existing agent without a role cannot gain one later.

The developer creates another agent with `execution_identity` set to this shape, using his own role's ARN:

```json
{"type": "aws_role", "role_arn": "arn:aws:iam::123456789012:role/example-role"}
```

He then creates the Sunday deployment for the new agent. A deployment for the old one would return a 400 error.